# Following a new connect token from claude.ai to the tunnel stack (Claude Enterprise MCP tunnels)

A replacement connect token makes a short trip before any tunnel client reads it.

It originates in claude.ai, where an Owner or Primary Owner opens the tunnel's page from **Organization settings > Tunnels** and creates it under **Connect tokens**, adding the date so that its name is its own. The value appears a single time, so the Owner delivers it through the organization's secrets manager and leaves the old token active.

The operator then enters it at a prompt. On a Helm install where the operator creates the Secret, the value goes into a new Kubernetes Secret with a timestamp in its name, under the key `connect-token`:

```bash
(
  printf 'Connect token: '; read -rs TOKEN; echo
  [ -n "$TOKEN" ] && printf %s "$TOKEN" |
    kubectl -n mcp-tunnel create secret generic "tunnel-connect-$(date +%Y%m%d%H%M)" \
      --from-file=connect-token=/dev/stdin
)
```

`kubectl` answers with the Secret's name.

On Docker Compose, the destination is the file `data/connect-token` in the deployment directory, written with mode `0400` and with `65532` as both owner and group:

```bash
(
  sudo -v && printf 'Connect token: ' && read -rs TOKEN; echo
  [ -n "$TOKEN" ] && printf %s "$TOKEN" |
    sudo install -m 0400 -o 65532 -g 65532 /dev/stdin data/connect-token &&
    sudo ls -l data/connect-token
)
```

A listing that shows the current time and a nonzero size confirms the write.

The two destinations treat the old token differently. The Helm command adds a Secret beside the old one, while the Docker Compose command replaces the stored token. Before running the Docker Compose command, make sure that the old token is in the secrets manager, and keep it there until it is revoked.